**A dispatcher function nobody wants to own**

A video-game studio has a Claude agent that tidies localization files. Its longest function inspects each action Claude requests, runs the matching shell command or file edit, and packages the output for the next call. One action differs from the rest: it looks up terms in the studio's own glossary service.

With a Messages API loop, all of this falls to the developer, who iterates `tool_use` content blocks, runs each tool and loops back with `tool_result` messages. Claude Managed Agents (beta) divides the work. Built-in tools, enabled with `{"type": "agent_toolset_20260401"}` in the agent's `tools`, run automatically inside the session sandbox. The studio's client handles only custom tools, which reach it as `agent.custom_tool_use` events. After migrating, the shell and file branches can go, and only the glossary lookup remains in the studio's code.